**Q: Smallest valid JSON to switch thinking off in a Claude API request?**

An object with a single key, `type`. On models that accept `"disabled"`, such as Claude Opus 5 and Claude Haiku 5.5:

```json
{
  "thinking": {"type": "disabled"}
}
```

Claude Sonnet 5.5 uses a different value, and it's the only model that accepts it:

```json
{
  "thinking": {"type": "between_tools"}
}
```

These minimal forms are also the complete ones. Adding `display`, `budget_tokens` or `block_binding` to either produces a 400 error. On those three models, keep effort at `high` or lower while thinking is off. Some models, Claude Mythos Preview among them, always think and don't let you turn it off.